Picture an assistant on the Claude Messages API with two tools: web search and the application's own inventory lookup. If Claude calls both in the same set of parallel tool calls, the API does not run the search yet. The application runs the lookup, sends back its result, and the search happens during that follow-up request. The first response marks this situation not with `pause_turn` but with `stop_reason: "tool_use"`.